# Troubleshooting tool calls in the Kotlin MCP client

These entries cover the Kotlin chatbot from the Model Context Protocol (MCP) tutorial "Build an MCP client". It runs tools on an MCP server for `claude-haiku-5-5` through the MCP Kotlin SDK and the Anthropic Java SDK. The client uses protocol version 2025-11-25 and does not connect to servers that accept only 2026-07-28.

## The output ends with `[Stopped after 10 tool-use turns]`

`processQuery` reached its cap, the constant `MAX_TOOL_TURNS = 10`, while the model was still requesting tools. The text of the final response is kept, but the tools it asked for were not run. After the loop, this code produces the notice:

```kotlin
var wantsTools = false
response.content().forEach { block ->
    when {
        block.isText() -> finalText.add(block.text().get().text())
        block.isToolUse() -> wantsTools = true
    }
}
if (wantsTools) finalText.add("[Stopped after $MAX_TOOL_TURNS tool-use turns]")
```

No notice appears when that last response requests nothing further.

## A tool failed, but no exception was raised

That is the expected behavior. A failing tool answers `mcp.callTool` with a result whose `isError` is set. Check that the builder for the `ToolResultBlockParam` sent back to the model passes the flag along:

```kotlin
.apply { if (result.isError == true) isError(true) }
```

With the flag forwarded, `claude-haiku-5-5` can read the error message and try something else.

## Part of a tool's output never reaches the model

The `CallToolResult` from `callTool` holds `content` as a list of blocks, and the client forwards only the text ones:

```kotlin
result.content.filterIsInstance<TextContent>().joinToString("\n") { it.text }
```

Any block that is not `TextContent` is filtered out. MCP blocks and Anthropic blocks have different shapes, so forwarding another kind means writing a conversion for it. The same filter is what narrows each block to the right type before `.text` is read.